After a test customer clicks approve, the developer of a property-listing writer has a new row in the database but no independent proof that the agency's Claude organization is really connected to the app.

The Claude Console confirms a Linked billing connection (a Claude Platform OAuth beta feature) in two places. On the developer's own User profiles page, the customer's profile appears as **Linked**. That status is visible only to members with the Admin role, so a teammate with another role won't see it. The second place is the app's **Overview** tab, which lists the customer under **Linked customers** along with the connection ID. That ID is the `connection_id` returned when the back end exchanged the authorization code, so the developer can compare it with the value stored on the agency's record.